**Laying out a new MCP proposal**

An author drafting a Specification Enhancement Proposal (SEP) for the Model Context Protocol (MCP) opens with a preamble and an Abstract of roughly 200 words. Motivation, Specification and Rationale follow in that order. The document then continues with Backward Compatibility and Security Implications, and it ends with Reference Implementation. This outline is supplied by the template `seps/TEMPLATE.md`, which sits with the SEP files in the modelcontextprotocol/modelcontextprotocol repository.